**How much warning do we get before Anthropic starts signing Access Transparency checkpoints with a new key, and where would I see it?**

For a planned new key, you get at least 30 days. Anthropic adds the key to the published key fingerprints table in its documentation that far ahead of the first checkpoint (signed log statement) the key signs. This applies to the Access Transparency log, a beta feature read through the Claude Compliance API.

In a planned rotation, where the new key takes over from an old one, the `log_keys` array from `GET /v1/compliance/transparency_log/keys` lists the key during that period too. A key added beside the current one shows up in `log_keys` only after it starts signing.